**`/login` over SSH with a Claude apps gateway**

`/login` in Claude Code works on a remote development machine that has no display when the organization uses a Claude apps gateway. The developer connects over SSH and runs the command on the remote box:

```
/login
```

They then open the verification link in the browser on their laptop. This works because gateway sign-in is a device flow, in which the CLI that polls is separate from the browser that approves.